**Study notes: the conditional refusals in Claude Tag read-only mode**

Read-only mode belongs to the Claude Tag API, a beta available to Claude Enterprise organizations. While it is on, each change a person makes in claude.ai or Slack to settings, channels, workspaces and Enterprise Grids, or Bundles is either refused or allowed. Three refusals come with an escape clause, and each clause turns on something different.

**Turns on where the edit is made.** Manual edits to `instructions` or `model` are refused unless two things are both true: the edit is made in Slack, and the target is a group direct message. A Slack edit on a channel fails the second test. A claude.ai edit on a group direct message fails the first.

**Turns on what the edit does.** A manual change to `environment_id`, the environment setting, goes through only when it starts or stops the use of a self-hosted runner pool. Every other change to it is refused.

**Turns on the channel's state.** Removing a channel from Claude Tag is refused unless that channel has a setting that stops the API from removing it.

None of these clauses turns on seniority. When a change is refused, an organization owner is refused like anyone else.

Keep these apart from refusals that have no clause but do have a Slack counterpart. Disconnecting a workspace or Grid in claude.ai is always refused under the mode, yet uninstalling Claude's Slack app is allowed, and it can disconnect a workspace and delete the workspace's data. Likewise, deleting a channel in Slack is allowed and takes the channel out of Claude Tag.

*Recall exercise:* An owner edits `model` on a workspace in claude.ai. Result: refused, since it is neither in Slack nor on a group direct message.